**`denyRead: ['~']` on Windows: one session only, right?**

Right. With Anthropic Sandbox Runtime on Windows (alpha), setting `filesystem.denyRead` to `['~']` makes your whole user profile unreadable for the session that carries the setting, even when the profile read grant has opened directories in it to sandboxed commands. In a settings file it looks like this:

```json
{
  "filesystem": {
    "denyRead": ["~"]
  }
}
```

The deny is released when that session ends, and the recorded grant is left in place. The next session that starts without this entry can read the granted parts of the profile again.